If you want to be asked first whenever Claude is about to message a session of yours on a different machine, Claude Code provides `isolatePeerMachines`. If you want a push notification at the moment Claude is waiting for your input, the key is `inputNeededNotifEnabled`. User, project, local, and organization-managed settings files can each contain either one.